Priya, a staff accountant, opens one of the files in Anthropic's finance plugin to see how it works and finds an odd phrase with two tildes in front of it: `~~data warehouse`. She wonders whether it is a typo or a product her company doesn't own.

It is a placeholder. In the finance plugin of the `anthropics/knowledge-work-plugins` GitHub repository, plugin files write `~~category` to stand for whatever tool the user connects in that category. The word after the tildes names a kind of tool, and the user's own connection fills it in. So `~~data warehouse` might mean Snowflake, BigQuery, or any other warehouse that has an MCP server, the kind of server through which the plugin connects to tools. Priya can read the phrase as "the data warehouse I have connected."